**Q: I maintain the OAuth side of our MCP server. Users of Claude Desktop on 3P get "Claude couldn't sign you in to `<server-name>` through this plugin." Is that on my end?**

That message does send you to the authorization server. In Claude Desktop on 3P (third-party), when it appears for a plugin's remote MCP server, check two things. First, confirm that the authorization server has a registration endpoint, since sign-in outside **Code** requires dynamic client registration. Second, confirm that it accepts this redirect URI:

```
claude://claude.ai/mcp-auth-callback/sdk
```

If your authorization server can't meet those requirements, the administrator can replace the plugin server with a `managedMcpServers` entry.